A platform team lead maintains an internal runbook for out-of-space problems. A teammate on an older install pastes an error that matches none of its entries. Claude Code worded its disk-full messages differently before v2.1.309, when they read:

```text
Your disk quota is full on the filesystem with Claude Code's temp directory <dir> (EDQUOT)
The filesystem with Claude Code's temp directory <dir>, or your disk quota on it, is full (ENOSPC)
Command output was lost: the temp filesystem at <dir> is full
```

The last form could also end `... is out of inodes`.

The same recovery steps apply as for the newer wording. The teammate frees space, inodes, or quota on the volume holding `<dir>`, or restarts Claude Code with `CLAUDE_CODE_TMPDIR` set to a directory on a volume with room, and then has Claude run the command again.